Kwame is building a sales-call assistant that should enter Zoom meetings in the name of a particular account manager, and he needs the credential that allows this. According to the Meeting SDK Bot (Linux) guide in the partner-built Zoom plugin (anthropics/knowledge-work-plugins), the bot joins "on behalf of" a Zoom user, and the credential for that is the user's OBF token.

He requests it from the REST API with a POST call carrying a bearer access token:

```bash
curl -X POST "https://api.zoom.us/v2/users/{userId}/token?type=obf&ttl=7200" \
  -H "Authorization: Bearer YOUR_ACCESS_TOKEN"
```

The `{userId}` placeholder identifies the account manager, and `type=obf` selects the token type. The response has two fields, `token` and `expire_in`:

```json
{
  "token": "eyJhbGc...",
  "expire_in": 7200
}
```

Kwame keeps the `token` value for the join step. The bot still cannot enter until that user is present in the meeting.